"Claude is having trouble starting sessions right now. Try again in a minute." and "You don't have permission to start a session here." are two Claude Tag session start errors with different causes. The first means the service that runs sessions is briefly unavailable, and a retry is the fix. The second means a permission check refused to start the session. When Claude knows which check failed, the permission message in the Slack thread names it.